**Q: If I turn on `disableSshSavedPasswords`, that wipes the SSH passwords people already saved in Claude Desktop, correct?**

It doesn't delete them. Setting this managed key to the JSON boolean `true` does two things: Claude Desktop stops offering to remember SSH passwords, and it stops using saved ones when it connects.

```json
{
  "disableSshSavedPasswords": true
}
```

The key is read from managed settings only, so it belongs in your organization's configuration and not in user or project settings. It requires Claude Desktop v1.49585.0 or later. Organizations that use server-managed settings need to set it in both places, meaning the server-managed settings and the managed settings on the computer.